**Making room for longer replies**

Ahmed generates large test fixture files with Claude Code through a gateway that uses a custom model name. He has been asking for each file in several pieces because a single reply doesn't have enough room.

Reply length is bounded by output tokens, and `CLAUDE_CODE_MAX_OUTPUT_TOKENS` sets the maximum number of output tokens for most Claude Code requests. Defaults and caps vary by model. When Claude Code can't resolve a model ID to a model it knows, as with Ahmed's custom name, the default is 32000 and the cap is 128000.

He raises the limit in Windows PowerShell:

```powershell
$env:CLAUDE_CODE_MAX_OUTPUT_TOKENS = "64000"
claude
```

Overshooting doesn't gain anything. Claude Code lowers a value above a model's cap to the cap, so `200000` on an unresolved model ID becomes 128000.